**Q: A colleague just sent me a deck, the meeting is soon, and I really only need to know a couple of specific things. Can Claude look them up so I don't have to hunt through every slide?**

Claude for PowerPoint handles this well. You can ask the add-in targeted questions about the presentation, and Claude searches the content and gives you a direct answer. A question can point at one slide, such as "What data sources are cited on slide 7?", or cover the whole deck, such as "Does this deck address regulatory risk?" Questions like these are helpful when you review a deck that someone shared before a meeting.